Before her backend script can ask Zoom about any meeting, Amara, an IT administrator at a logistics firm, has to get it a credential that Zoom accepts. The meeting dashboard example in the Zoom plugin (anthropics/knowledge-work-plugins) does this in its `getAccessToken` helper, using three environment variables.

```javascript
const credentials = Buffer.from(
  `${process.env.ZOOM_CLIENT_ID}:${process.env.ZOOM_CLIENT_SECRET}`
).toString('base64');

const response = await axios.post(
  `https://zoom.us/oauth/token?grant_type=account_credentials&account_id=${process.env.ZOOM_ACCOUNT_ID}`,
  null,
  { headers: { 'Authorization': `Basic ${credentials}` } }
);

return response.data.access_token;
```

The client ID and client secret are joined with a colon, encoded as base64, and sent after `Basic` in the `Authorization` header. The request body is `null`, since the grant type and account ID travel in the URL's query string. The helper reads `access_token` from the response, and that value authorizes the later call for meeting details.